**I'd like to know how many tokens a request is before sending it. Must I rebuild all my messages in a separate struct for that in Rust?**

No rebuilding is needed. The Claude API Rust SDK (the `anthropic` crate, in beta) can derive the token-count request from the message params you already have. Pass a reference to your `MessageCreateParams` to `MessageCountTokensParams::from`, then give the result to `count_tokens`:

```rust
let count = client
    .messages()
    .count_tokens(MessageCountTokensParams::from(&params))
    .await?;
```

In this snippet, `client` is an `anthropic::Client` and `params` is the same value you would give to `client.messages().create`. The method lives on `client.messages()`, next to `create`.